**Q: I left the egress allowlist in our MDM profile and only return the per-user stuff from our Claude Desktop bootstrap endpoint. The allowlist isn't applying. Bug?**

That's expected behavior. The egress allowlist is one of the keys a bootstrap server can set, and when the server's JSON response omits such a key, Claude Desktop treats it as unset. It does not inherit the value from MDM.

Make your endpoint return every key you want applied, shared ones included. For example, the profile object your handler returns would carry the allowlist alongside the rest:

```js
allowedEgressHosts: ["pypi.org", "registry.npmjs.org"],
```

Check the other settings in your MDM profile for the same problem.